**What goes inside each entry of the `requests` list for Claude's batch endpoint?**

Two keys. In the Message Batches API, a request is an object with a `custom_id`, a label you pick, and `params`, which holds the Messages request parameters: `model`, `max_tokens`, `messages` and, if you want one, `system`. Labels can be descriptive strings like `"simple-question"`, `"image-analysis"`, `"system-prompt"` or `"multi-turn"`. In Python:

```python
batch_requests = [
    {
        "custom_id": "simple-question",
        "params": {
            "model": "claude-sonnet-5-5",
            "max_tokens": 1024,
            "messages": [{"role": "user", "content": "What is quantum computing?"}],
        },
    },
]
response = client.beta.messages.batches.create(requests=batch_requests)
```

The `custom_id` sits beside `params`, not inside it, and it reappears on the matching result.